**Q: Someone reposted our content. If I run it through the ip-legal plugin's infringement triage as a copyright matter, what gets looked at?**

The copyright mode of the infringement-triage skill, part of Anthropic's claude-for-legal repository, has Claude walk these factors:

- ownership
- registration
- access
- substantial similarity
- fair use
- the DMCA safe harbor, if applicable

The first five are listed without a condition, while the safe harbor is considered only where it applies to the facts. The result is a flag list that marks what cuts toward the senior party, what cuts toward the accused and what is mixed. It is a triage for an attorney to review, and the skill tells Claude never to conclude that the work was or wasn't infringed.